A service already calling the first-party Claude API or Amazon Bedrock may want a second platform to switch to. Running workloads on several platforms and failing over between them is allowed. One candidate reached through an AWS account uses capacity kept apart from both of those, in a separate pool. That candidate is Claude Platform on AWS, which Anthropic operates.